A coworking-space operator has pointed its member-support agents at the company's own model proxy. The remaining question is how the server should prove its identity to that proxy. The developer assumed some method would be picked automatically.

No method is picked automatically. On a self-hosted Claude Managed Agents server with `inference.provider: gateway`, the setting `inference.credentials.supplier` (environment variable `CMA_INFERENCE__CREDENTIALS__SUPPLIER`) is required and has no default. It says where the gateway's credential comes from, and it takes one of three values:

- `env`: a single long-lived key.
- `oauth_exchange`: short-lived tokens.
- `azure`: Microsoft Entra ID tokens issued to the server's own Azure identity.

The operator's proxy hands out expiring tokens, so this line goes in the settings file:

```yaml
inference:
  provider: gateway
  credentials:
    supplier: oauth_exchange
```

Each supplier has required settings of its own. `oauth_exchange`, for example, needs `inference.credentials.assertion.url` and `inference.credentials.assertion.auth.type`.